**Untitled and titled enums in SEP-1330**

Untitled and titled enums were distinguished by SEP-1330, the Model Context Protocol (MCP) proposal created on 2025-08-11. An untitled enum lists its values with no separate display name, which suits values that are human readable and fine to show as they are. A titled enum pairs each value with a title, meaning a display name, and suits values that are not optimal for display. The proposal is Final and preserved as a record of the accepted design, with the current MCP specification as the authority.